Poorly written instructions in some cases, limits on the model's ability to modify or extend them, and frequent bloating of the context window are the three faults Anthropic finds in traditional agent tools. Its January 22, 2026 article sets code against them as something that documents itself, can be changed, and need not stay in context constantly. On that reasoning, scripts can be packaged as tools inside Agent Skills. One skill's slide-decks.md file refers to its script in a single line:

```
Use the `./apply_template.py` script to update a pptx file in-place.
```